To link a Linux application against the Zoom Video SDK, the build names the SDK library `videosdk` alongside `Qt5Core`, `Qt5Gui`, `Qt5Network`, `Qt5Qml` and `Qt5Quick`, and declares the directory where the SDK's libraries are kept. The Qt5 dependencies guide in the partner-built Zoom plugin, from Anthropic's knowledge-work-plugins repository, puts both declarations in `CMakeLists.txt`:

```cmake
# Link SDK libraries
link_directories(${CMAKE_SOURCE_DIR}/lib/zoom_video_sdk)

target_link_libraries(${PROJECT_NAME}
    videosdk
    Qt5Core Qt5Gui Qt5Network Qt5Qml Qt5Quick
)
```